A release engineer is auditing the GitHub Actions her team relies on and finds what looks like the same code in two places: a standalone repository for the Claude Code Base Action, and a folder inside another Anthropic repository. She needs to know which one is the original before she records it in her notes.

The file `base-action/MIRROR_DISCLAIMER.md` in anthropics/claude-code-action settles it. It says the Claude Code Base Action repository is an automated mirror of the `base-action` directory from anthropics/claude-code-action. The original is therefore that `base-action` directory, and the standalone repository is a copy produced automatically from it.

She lists anthropics/claude-code-action as the origin of the Base Action, the GitHub Action that runs Claude Code inside GitHub Actions workflows, and notes the other repository as its mirror.